**Asking SPIRE for a token with Anthropic's audience**

A JWT-SVID meant for the Claude API is always requested with the audience `https://api.anthropic.com`. A JWT-SVID is the signed JWT that proves a SPIFFE workload's identity in Workload Identity Federation. When the spiffe-helper sidecar does the fetching, it also needs the SPIRE Agent socket path, an output directory and a file name. All of these go in `helper.conf`:

```text
agent_address = "/run/spire/sockets/agent.sock"
cert_dir      = "/var/run/secrets/anthropic.com"
daemon_mode   = true

jwt_svids = [{
    jwt_audience       = "https://api.anthropic.com"
    jwt_svid_file_name = "token"
}]
```

Since the file lands under `cert_dir`, the token ends up at `/var/run/secrets/anthropic.com/token`.